**How to build a tool list for the session tool runner (Python)**

The session tool runner is an SDK helper for self-hosted sandboxes in Claude Managed Agents (beta). It runs the tool calls of a single session, and it suits code that has already claimed the work. Python exposes it as `client.beta.sessions.events.tool_runner()`, TypeScript as `client.beta.sessions.events.toolRunner()` and Go as `client.Beta.Sessions.Events.NewToolRunner()`.

1. **Create an `AgentToolContext`.** This object is the execution context for tool calls. It fixes the working directory and the path policy, and it can download the session's skills. `EnvironmentWorker` manages one automatically, but with the tool runner you set it up yourself.

2. **Pass the context to the toolset function.** `beta_agent_toolset_20260401(env)` returns the standard implementations of `bash`, `read`, `write`, `edit`, `glob` and `grep`. In the code below, `client` is your SDK client and `work` is the claimed work item.

```python
from anthropic.lib.tools.agent_toolset import (
    AgentToolContext,
    beta_agent_toolset_20260401,
)

async with AgentToolContext(
    workdir="/workspace", client=client, session_id=work.data.id
) as env:
    # skills downloaded to /workspace/skills/<name>/
    tools = beta_agent_toolset_20260401(env)
```

Because `workdir` is `/workspace`, each skill lands in `/workspace/skills/<name>/`.

3. **Give the list to the runner.** The runner accepts it through the `tools` option (Go `Tools`).

4. **Choose a concurrency limit if needed.** The runner takes `max_concurrent_calls` (TypeScript `maxConcurrentCalls`, Go `MaxConcurrentCalls`), the same option that `EnvironmentWorker` has. It sets how many of a session's tool calls can run at once and defaults to 1.

In TypeScript the toolset function is `betaAgentToolset20260401(ctx)`, and in Go it is `agenttoolset.BetaAgentToolset20260401(env)`.